**If the Claude Tag console already checks my gateway when I connect it, why do I need a check of my own? Aren't they the same thing?**

They are two different checks done by two different parties. The **subject check** belongs to your gateway, the service you run between Claude and your internal systems. It runs on every identity token the gateway receives and confirms that the token belongs to your organization.

The **connection check** belongs to the console. It runs once, when you connect the gateway, and its purpose is to confirm that your gateway performs the subject check. It tests your code and doesn't replace it, so the gateway must still examine every token that arrives.